A default visual style can emerge from Claude Sonnet 5 when frontend and design briefs are left open-ended, with the model settling into one consistent look. The fit of that look varies by product. Some briefs come out well in it. Dashboards, dev tools, fintech, healthcare, and enterprise apps are the categories where it can be a poor match, so briefs for those products benefit from stating a direction.